The header value `compact-2026-09-04` has to accompany Messages API requests that use compaction and preserved thinking, the Claude Platform beta in which thinking blocks in turns kept after an API-written summary can remain valid. In the Python SDK it goes in the `betas` list of `client.beta.messages.create`. The request below asks Claude Fable 5.1 to summarize the first two messages of `history`, the conversation's message list.

```python
summary = client.beta.messages.create(
    model="claude-fable-5-1",
    max_tokens=16000,
    betas=["compact-2026-09-04"],
    messages=history[:2],
    compaction={"type": "summarize"},
)
```